Since Tuesday's redeploy, the server that relays her team's model requests has misbehaved, and Farah, the on-call engineer, is about to file a report that says only "it broke after an update".

A useful Claude apps gateway issue report has four parts:

- The gateway's stderr for the relevant window.
- Her `gateway.yaml`, the configuration file read at boot, with secrets redacted.
- The gateway version.
- What changed recently, which here is Tuesday's redeploy.

Farah can find the version in two places: on the landing page at `/`, and in the `x-cc-gateway-version` response header on `/managed/settings`. The stderr output needs care before sharing. It includes the audit event stream, and the audit log records developer identities. She should review and redact it before posting to a public issue.